A hand-written HTTP request to a Claude Managed Agents thread stream can come back as 404 even though the path and both IDs are correct. A wrong path or a wrong ID is the first meaning of a 404 on a stream URL, and once those are ruled out, one cause is left. The thread endpoints are gated behind the beta and don't exist for requests outside it, so the missing piece is the managed-agents beta header.